# Canvas or VideoPlayer: Comparing the Two Ways to Receive a Zoom Web Screen Share

In the Zoom Video SDK for Web, viewing another participant's screen is a separate operation from sending your own with `startShareScreen`. The screen-share guide in the partner-built Zoom plugin (in Anthropic's knowledge-work-plugins repository) shows two methods for the receiving side.

| | Canvas-based | VideoPlayer-based |
|---|---|---|
| Status in the guide | Legacy | Recommended, SDK 2.2.10 and later |
| Call on `'Active'` | `startShareView(receiveCanvas, userId)` | `attachShareView(userId)` |
| Call on `'Inactive'` | `stopShareView()` | `detachShareView(userId)` |

Both methods respond to the same event, `active-share-change`, whose payload gives the sharer's `userId` and a `state` of `'Active'` or `'Inactive'`. In the code below, `stream` is the media stream from `client.getMediaStream()`.

With the legacy method, the app passes in its own canvas, and the stop call takes no arguments:

```javascript
const receiveCanvas = document.getElementById('share-view-canvas');

client.on('active-share-change', async (payload) => {
  const { state, userId } = payload;
  if (state === 'Active') {
    await stream.startShareView(receiveCanvas, userId);
  } else if (state === 'Inactive') {
    await stream.stopShareView();
  }
});
```

With the recommended method, `attachShareView` hands back a VideoPlayer element for the app to append to a container. Cleanup has one more step. The result of `detachShareView` may be an array of elements or a single element, so the plugin's example tests it with `Array.isArray` and calls `.remove()` on whichever it finds:

```javascript
client.on('active-share-change', async (payload) => {
  const { state, userId } = payload;
  if (state === 'Active') {
    const element = await stream.attachShareView(userId);
    document.getElementById('share-container').appendChild(element);
  } else if (state === 'Inactive') {
    const elements = await stream.detachShareView(userId);
    if (Array.isArray(elements)) {
      elements.forEach(e => e.remove());
    } else if (elements) {
      elements.remove();
    }
  }
});
```